**Q: We maintain a legacy service pinned to Claude Sonnet 4 and Claude Opus 4.1. What kind of thinking do those older models have?**

Extended thinking only. Claude Sonnet 4.5, Claude Opus 4.1, Claude Opus 4, and Claude Sonnet 4 have no adaptive thinking. On platforms that still serve them, reasoning is turned on with thinking type `"enabled"` and a fixed budget in `budget_tokens`. Availability is the condition to watch: this applies only where the platform still offers the model, so check each model's deprecation status. Extended thinking is itself a deprecated setting on Claude Platform, and moving your service to adaptive thinking means moving to a model that supports it, such as Claude Sonnet 4.6 or Claude Opus 4.6.